**Q: I'm browsing Anthropic's financial-services repo on GitHub and see something called `ic-memo` under private equity. What's it for?**

It is a slash command that drafts an investment committee memo. In the anthropics/financial-services repository it belongs to the private-equity vertical plugin, one of the bundles of skills, slash commands and data connectors grouped by financial-services vertical. The file is `plugins/vertical-plugins/private-equity/commands/ic-memo.md`, and its description reads "Draft an investment committee memo".

Treat what it produces as a draft. The repository's README says that its agents draft analyst work product, memos included, for review by a qualified professional, and that nothing in the repository constitutes investment, legal, tax, or accounting advice. Every output is staged for human sign-off, and you are responsible for verifying it.